Having inherited a Cube account from a colleague who left, an accountant wants an inventory before building anything new. She would like to know which dashboards, planning tables and tags already exist so that she doesn't make duplicates.

The Cube MCP server, which Claude uses through the Cube Software listing in the Claude marketplace, has five tools whose names begin with `list_`:

```
list_companies
list_connections
list_dashboards
list_planning_tables
list_tags
```

Three of them match her inventory by name: `list_dashboards`, `list_planning_tables` and `list_tags`. The other two, `list_companies` and `list_connections`, cover companies and connections. After adding the plugin with "Add to Claude," she can ask Claude for each list in turn. According to the marketplace page, her Cube permissions are enforced on every request she makes.